**Three kinds of user in the ai-governance-legal plugin, compared**

During setup, the `cold-start-interview` skill of the `ai-governance-legal` plugin (in Anthropic's `claude-for-legal` repository) asks who will use the plugin day to day. The answer sets the work-product header, the label placed on every output.

| Role | Who it covers | Header |
|---|---|---|
| 1. Lawyer or legal professional | Attorney, paralegal, legal ops working under attorney oversight | "PRIVILEGED & CONFIDENTIAL — ATTORNEY WORK PRODUCT" |
| 2. Non-lawyer with attorney access | Founder, business lead, contracts manager, HR or procurement, with an in-house or outside attorney to consult | "RESEARCH NOTES — NOT LEGAL ADVICE" |
| 3. Non-lawyer without regular attorney access | Someone handling the work themselves | "RESEARCH NOTES — NOT LEGAL ADVICE" |

Roles 2 and 3 keep every feature: research, review, drafting and tracking. The skill tells Claude to explain two differences to them a single time instead of repeating the explanation on each output. Outputs are framed as research for attorney review and not as verdicts. The plugin also pauses before steps that have legal consequences, such as approving an AI use case for deployment, signing a vendor AI agreement or certifying an impact assessment. At those points it asks whether an attorney has reviewed the matter and puts together a short brief so that the conversation is fast.

Role 3 alone gets directions for finding a lawyer. The skill calls the professional regulator's referral service the fastest starting point: the state bar in the US, the SRA or Bar Standards Board in England & Wales, the Law Society in Scotland, Northern Ireland, Ireland, Canada or Australia, or the local equivalent. It adds that many offer free or low-cost initial consultations.